Project linking for Enterprise Frontier Safeguards (EFS, beta) covers every Google Cloud project that a platform will use to serve its end customers on Claude models on Google Cloud (Google managed). The buckets and the encryption key may be in the project that calls Claude or in a different one, and each project involved gets linked. Avoid a project that already serves production traffic, since its requests can be refused during setup. Ask your account team first about any project that another of your Anthropic organizations uses.